`daily_summary`, an example TypeScript listener (event-driven script) in the email-agent demo of Anthropic's claude-agent-sdk-demos repository, reports its findings in a single notification. The message opens with the total number of unread emails and gains one line for each category that is not empty. Its priority is `"high"` only when urgent mail exists and `"normal"` otherwise.

```typescript
const parts = [`☀️ Good morning! You have ${unread.length} unread emails`];

if (urgent.length > 0) parts.push(`\n• ${urgent.length} urgent 🚨`);
if (other > 0) parts.push(`\n• ${other} regular 📬`);
if (hasAttachments.length > 0) parts.push(`\n• ${hasAttachments.length} with attachments 📎`);
if (newsletters.length > 0) parts.push(`\n• ${newsletters.length} newsletters 📰`);

await context.notify(parts.join(""), {
  priority: urgent.length > 0 ? "high" : "normal"
});
```